**Decision guide: choosing a playback mode for a recorded Claude demonstration**

A developer who records a workflow and replays it as context for Claude computer use has to decide how closely Claude should follow the recording. Anthropic's article "Best practices for computer and browser use with Claude", dated May 13, 2026 and written for the Claude 4.6 family (Opus 4.6, Sonnet 4.6, Haiku 4.5) and Opus 4.7, suggests supporting a strictness parameter that is included in the context prompt. It gives two reasons: workflows differ in how much adherence they need, and some are so long that their input tokens degrade latency and increase cost. The parameter has three modes.

**Does the exact sequence of steps matter?** Choose Strict. The prompt tells Claude to follow the steps exactly, and to stop and report if the UI has changed too much. Anthropic says this mode is good for compliance-sensitive workflows.

**Does the interface change frequently while the goal stays the same?** Choose Goal-oriented. Claude is told to focus on the end result and to treat the recorded steps as hints rather than instructions. For this mode Anthropic suggests an extra stage, in which a model summarizes the recorded demonstration and that summary is passed to the computer use model.

**Does neither condition apply?** Choose Adaptive. Here the instruction is to use the demonstration as a guide while adapting to UI changes. Anthropic calls Adaptive the best default for most use cases, because it handles minor layout shifts, updated button labels and reorganized menus gracefully.